Vercel, AWS, GCP, Cloudflare, Supabase and OpenTelemetry are among the log sources supported by one observability and security platform in the Claude marketplace. Its listing puts the total at 80+ log sources and gives those six as examples. The platform making this claim is Sazabi, whose connector lets users search production logs from within Claude.